**Repeating the same multi-step prompt in Claude Code**

Some prompts get typed into Claude Code again and again: the checks run before a commit, the summary for a standup, the description for a pull request, the release notes. When a prompt like this has several steps, comes up regularly and should be reusable by everyone on the team, Claude Code has a feature made for it. The recurring task can be saved in a `SKILL.md` file as a skill.